**Q: Our security team wants Claude Tag locked to mention-only across all of Slack. Can't we enforce that through `How Claude participates`?**

No. Claude Tag has no organization-wide mention-only setting. `How Claude participates` and the muting commands, such as `!mute`, are guidance that Claude Tag follows, not enforced boundaries.

For a boundary that is enforced, use one of these controls:

- the spend limit
- the `Who can tag Claude` setting
- a connector blocked under Organization settings › Connectors
- the `Enable Claude Tag` switch at the top of the Claude Tag admin page
- a scope's enable switch, meaning `Enable Claude Tag in this workspace` or `Enable Claude Tag in this channel` (per-scope switches are an Enterprise-plan capability)